The `Client` constructor of the Anthropic PHP SDK, used for Claude Managed Agents, can be called with or without the `apiKey` argument, and the two forms serve different cases. Without it, the client resolves credentials from `ANTHROPIC_API_KEY`, `ANTHROPIC_AUTH_TOKEN` or an `ant auth login` profile; this is the preferred form for local development, where a key should not be hardcoded. The `apiKey` form is only for when a specific key must be injected.

```php
use Anthropic\Client;

$client = new Client();                        // preferred for local development
$client = new Client(apiKey: 'your-api-key');  // only to inject a specific key
```